**Q: I remember hearing that cleanup in the claude-quickstarts browser-use-demo could throw an AttributeError. I assume they fixed that by rewriting the cleanup method?**

The logged fix was made in the `__init__` method, and no rewrite of cleanup is recorded. In `browser_use_demo/tools/browser.py`, `__init__` was missing the initialization of an attribute named `cdp_url`. On 10/6/25 that initialization was added, to prevent an AttributeError in the cleanup method. The change is listed in the CHANGELOG.md of the browser-use-demo in the anthropics/claude-quickstarts repository, under the same date as two path corrections to the file: one for the `browser_tool_utils` directory and one for the `browser_key_map` import.